Priya tests software for a university's course registration portal. Students have complained that a pop-up window traps them when they navigate without a mouse. Before recommending a tool to the developers, she wants to know exactly what it covers today, as opposed to what it may cover later.

For Deque's Axe Accessibility plugin in the Claude marketplace, the listing gives a specific answer. It currently powers the Axe MCP Server's scan -> remediate -> verify workflow, in which the coding agent scans for accessibility issues, fixes them and then verifies the result. It also provides guided tests in three areas: keyboard access, interactive elements and modal dialogs. Those tests run on request, so Priya's developers would ask for the keyboard and modal dialog tests to examine the pop-up. The listing adds that the toolkit is "expanding over time."